**Amazon Bedrock (bedrock-runtime): access path and models**

For background compaction, the beta that writes a summary while a conversation continues, Amazon Bedrock (bedrock-runtime) uses the InvokeModel API and expects the `compact-2026-09-04` beta in the request body. Sixteen models are listed:

- Claude Fable 5.2, 5.1, 5
- Claude Mythos 5.2, 5.1
- Claude Opus 5.6, 5.5, 5, 4.8, 4.7, 4.6
- Claude Sonnet 5.6, 5.5, 5, 4.6
- Claude Haiku 5.5